**What's "context anxiety," and why does Anthropic bring it up when talking about harnesses?**

"Context anxiety" is the name for a pattern seen on Claude Sonnet 4.5: as an agent neared the end of its context, it would rush to finish, cutting work short rather than using the room it had left. Anthropic's fix was to add context resets to the harness, the scaffolding around the model, which baked in an assumption that the model needed help staying coherent near the limit. On Claude Opus 4.5 the behavior was gone, and the resets were just overhead. Anthropic cites the episode, in explaining Claude Managed Agents, to show that an agent breaks down when its harness doesn't evolve alongside model intelligence.